**Adding an event type without losing existing subscriptions**

To add an event type to a Claude API organization webhook endpoint, send the complete list you want, including the types already enabled, because whatever list is sent overwrites the previous one. An endpoint receiving `external_key.failed` keeps it only if the new list repeats it:

```json
{"enabled_events": ["external_key.failed", "external_key.recovered"]}
```

Sending `[]` does not remove anything; the current set stays. The field is `enabled_events` in Update Organization Webhook Endpoint. This beta needs `anthropic-beta: webhooks-2026-10-07`, must be turned on by Anthropic for the organization, and excludes organizations with HIPAA readiness enabled.